A Claude Code cloud session pushes its branch to GitHub when Claude reaches a stopping point, and you then have four options: review the diff, leave inline comments, create a PR, or send another message so Claude keeps going. Creating the pull request and making further edits both happen in the same conversation. Before the push, while Claude is still working on the cloud VM, you can watch and steer throughout, or step away and return when it's done.